**Q: There's a database ending in `_upgraded` left over from our self-hosted Claude Managed Agents restore. Junk? And how do I confirm we're actually done?**

It isn't junk yet. The database whose name ends in `_upgraded` still holds what clients wrote after the backup. Drop it once you no longer need that data.

To confirm the restore, start a session with an agent that isn't paused and check that it can run a command. Start your applications again only if it can. Ask the creators of any scheduled deployments that you paused to unpause those they still want.

Files API users have one more check, which lists the files whose contents are gone:

```
cma-server files audit
```

Run it as the documentation in the new release archive shows.